**How to verify an MCP tunnel release and recover a failed Argo CD setup sync (Claude Enterprise)**

This procedure covers two points where a Claude Enterprise MCP tunnel deployment on Argo CD can stop: verifying the release with cosign, and the setup Job. Commands assume the install name `mcp-tunnel`, so substitute your own if it differs. For a research preview tunnel, the steps apply only on release 3.0.0 or later.

**1. Resolve verification errors before deploying.** A chart or image that fails verification must not be installed or run. Two cosign errors have fixes that you can apply yourself:

- `tuf refresh failed`: allow the connection to `tuf-repo-cdn.sigstore.dev`, or verify from another machine.
- `no signatures found`: check that cosign is version 3 or later, that the address is the public one on `us-docker.pkg.dev`, and that the digest matches the MCP tunnel releases list. Then verify again.

Contact your Anthropic account team for any other error, or if `no signatures found` survives those three checks.

**2. If the sync fails at setup, correct the cause first.** Read the error and apply its fix:

```bash
kubectl -n mcp-tunnel logs job/mcp-tunnel-setup
```

**3. Delete what the sync left behind.** This command removes the setup Job together with its log:

```bash
kubectl delete job,sa,role,rolebinding,netpol -n mcp-tunnel \
  --field-selector metadata.name=mcp-tunnel-setup
```

**4. Release any object that stays.** Remove its `argocd.argoproj.io/hook-finalizer` finalizer, for example with `kubectl edit`.

**5. Sync again.** When the new sync fails immediately and shows the first sync's message, sync once more.